The new head of quality at a biotech sponsor is reading a draft protocol. He wants to see who keeps written procedures for what, and who may come to examine a site's files.

Quality assurance (QA) is covered in Section 10.8 of protocols drafted with the clinical-trial-protocol skill from Anthropic's anthropics/healthcare repository. The skill separates two sets of standard operating procedures (SOPs). Sponsor SOPs cover all aspects of study conduct, such as monitoring, data management and safety reporting. Site SOPs cover site-specific procedures, such as informed consent, adverse event (AE) reporting and lab processing. Training on the SOPs is required.

Under audits, the skill lists three items. The sponsor's QA department audits sites periodically. The FDA carries out inspections, either for cause or routine. Sites prepare for both by maintaining inspection-ready study files.